**AWS credentials instead of a Bearer key**

A Bearer API key is not how curl authenticates when it updates a telemetry destination (an OpenTelemetry endpoint for exported spans) on Claude Platform on AWS. The request to this beta operation is signed with AWS credentials under AWS SigV4. The access key pair goes in as `--user "$AWS_ACCESS_KEY_ID:$AWS_SECRET_ACCESS_KEY"`. The signing option needs the region and a service name, and for Claude Platform on AWS that name is `aws-external-anthropic`:

```bash
--aws-sigv4 "aws:amz:$AWS_REGION:aws-external-anthropic"
```